**Q: I read that Claude Fable 5.1 makes tool calls one at a time. My app only handles requests like "pull these four records and compare them." Should I expect that to run serially?**

Probably not. Parallel calls are the normal behavior for Claude Fable 5.1: given a request that names several things to fetch, as yours does, it usually issues those tool calls in parallel.

What you read describes the exception. It shows up in coding and computer-use loops, such as custom coding agents and bash-and-editor harnesses, where the task implies the next independent calls and the request never lists them. There the model might make one call per turn. Your requests spell out the items, which puts them in the usual case.